A developer at a market research agency turned on upload screening and chose the strict failure policy. Every spreadsheet still reaches Claude, although his security server blocks prompts correctly.

The likely cause is a server that was never updated for files. In Inference hooks for Claude Enterprise, file checks (in beta) send the AI security server a file frame, a message about a covered file that needs a verdict. The protocol tells servers to allow a frame type that they don't recognize, so an older server normally answers `allow` to file frames.

Such a server allows every file, whatever the **Failure handling** setting. **Block the request** governs what happens when the server can't deliver a verdict, and here it is delivering one. The correct order is to add file frame rules to the server first, and only then turn on **Check files** and confirm.